Anthropic's Notion case study reports results for three of Notion's enterprise customers using its Claude-powered AI features. Osaka Gas estimates a 35% reduction in time spent searching for information. Remote saves an estimated 10 minutes per search across 300 daily queries. dbt Labs saves over $35k annually because Notion's functionality eliminated the need for separate AI tools.